An engineering lead, Hannah, has been handed a progress report on a legacy rewrite and wants to know what was actually checked to produce it before she trusts it.

The report came from `modernize-status`, a command in the Code Modernization plugin for Claude Code, which works in four steps. First is an inventory: it looks in `analysis/$system/` and `modernized/$system*/` (`$system` is the system's name) and builds a table with one row per stage, giving each artifact's presence and modification time. Second, it flags stale artifacts, meaning files older than ones they derive from. Third, it runs a secrets hygiene check. Fourth, it closes with a verdict. Hannah can read the inventory table to see which files exist and when each last changed.